Where do the model choice, system prompt, tools, MCP servers and skills for a Claude Managed Agents session live? They sit together in one versioned object that can be used again for later sessions, and that object is called an agent configuration. Developers who prefer to work visually can build an agent, adjust its settings and try it out inside the Claude Console. The interface for that work is named the Console agent builder.